**Comparing request one and request two**

Lay the opening call of a paused Claude turn beside its continuation in the Python example and only two arguments differ. `messages` has gained the assistant's complete blocks, and the token from the paused response has been added:

```python
# first request
resumption={"type": "enabled"}

# resuming request
resumption={"type": "enabled", "token": resumption.token}
```

`model="claude-opus-5-6"`, `max_tokens=32768` and `betas=["resumption-2026-10-08"]` appear identically in both. The match is deliberate: Resumable Messages, in beta on the Claude API, has you send the same request again and alter only those fields that are permitted to change.